**If staging and production both live under our Claude Enterprise parent, will their invoices and member lists get mixed together?**

They stay apart. Every organization linked beneath a Claude Enterprise parent, whether it is a claude.ai organization or a Claude Console organization, keeps its own billing, members, projects, and API keys. What the linked organizations have in common is identity, single sign-on (SSO), and SCIM. One parent can hold many such organizations, so a production and staging split is a normal arrangement. When you need an inventory of them, the Compliance API's List organizations capability lets you list them with one key.